**Oldest-first transcript read also fails as too large**

*Q: I already switched to `order=asc` for a huge local session in the Claude Compliance API and got `transcript_page_read_limit_exceeded` again. Now what? Abort the export?*

Keep the export going, and don't retry that request. When an oldest-first call to `GET /v1/compliance/apps/sessions/local/{session_id}/messages` returns this error code, take these steps:

1. Hold on to the pages you have read so far.
2. Mark the session as incomplete in your records.
3. Carry on with the remainder of the export.
4. Contact your Anthropic representative and include the value of the `request-id` response header.

Log that header when the error occurs so it is available when you report the problem.